**Device trial, not drug. Does the clinical-trial-protocol title page still get an IND number?**

No, a device protocol gets an IDE number. Step 2 (Clinical Protocol Foundation) of the clinical-trial-protocol skill in Anthropic's anthropics/healthcare repository chooses regulatory identifiers by trial type, matching the skill's two pathways of IND for drugs and IDE for medical devices. A EudraCT number is listed if the trial is international. The prescribed labels are:

```
**IND NUMBER:** [TBD or if known]
**IDE NUMBER:** [TBD or if known]
**EudraCT NUMBER:** [TBD or if applicable]
```

Other relevant regulatory identifiers can also appear in this part of the title page. For any item not yet determined, such as an IND or IDE number, Claude is told to use the placeholder text [TBD].